Newly made an Owner of a hotel group's Claude Enterprise organization, Samira starts a spreadsheet of every plugin and skill in use. She plans to ask each department what it has, because she suspects that staff have built things of their own.

Claude already keeps that list for Team and Enterprise organizations. The **Inventory** tab of **Plugins & skills** in **Organization settings**, or the **Plugins** page in the layout with a **Library** group, shows the skills and plugins the organization governs in one table. It includes:

- what the organization uploaded or syncs from a marketplace, meaning a repository or catalog that plugins come from
- plugins from Anthropic's catalogs, which are Anthropic's default marketplaces
- what members created for themselves or shared

From this same place Samira reviews items, sets their availability for claude.ai and Cowork, and adds the group's own plugins.